A junior lawyer at a manufacturer receives a proposed contract change that goes beyond what he may approve. Down the hall, his supervising counsel has suggested revisions to the team's standard positions waiting for her decision. Both use the `commercial-legal` plugin from Anthropic's claude-for-legal repository, and each needs a different command:

```
/commercial-legal:escalation-flagger
/commercial-legal:review-proposals
```

The junior lawyer runs `escalation-flagger`. It handles a deviation, a departure from the team's playbook of contract positions, that exceeds the user's authority, and routes it to the right approver with a drafted ask. The supervising counsel runs `review-proposals`. It covers pending playbook updates, the positions that the plugin's deviation monitor has flagged for revision, and lets her approve or reject the proposals.